Kenji, a developer at a publishing house, copied an add-on's identifier from a friend at another company and tried to add it to his team's Claude Tag setup. The call came back with HTTP 400.

He was using Update Bundle Plugins (`POST /v1/organizations/claude_tag/bundles/{bundle_id}/plugins`), the beta Claude API method that replaces the Plugins a Claude Tag Bundle holds. Every Plugin that an update adds has two requirements: it is an identifier starting with `plugin_`, such as `plugin_01JyHfbRkZvD1gW7oTqXc3Ne`, and it is available to the organization. Adding one that is not available returns status 400 with `plugin_not_available` in `error.details.error_code`.

If Kenji sees that code, he removes the borrowed identifier from `plugin_ids` and adds only Plugins available to his own organization. The availability check concerns additions only, and entries the Bundle already holds can always be kept.